A nightly job at a logistics startup relied on an agent on the API platform, and this morning the agent is not where Lena expects it. She needs to know whether a teammate archived it or deleted it.

The Compliance API keeps those events apart. `GET /v1/compliance/activities` returns three activity types for them:

- `platform_agent_created`: an agent was created on the API platform.
- `platform_agent_archived`: an agent was archived on the API platform.
- `platform_agent_deleted`: an agent was deleted from the API platform.

Each one identifies the agent with an `agent_id` string such as "agent_01HX...".

```
GET /v1/compliance/activities?activity_types[]=platform_agent_archived&activity_types[]=platform_agent_deleted
```

Lena looks through the results for her job's `agent_id`. The `type` tells her which of the two happened, and the `actor` tells her who did it.